**Connecting Knock to a coding agent**

A developer who wants Knock connected to a coding agent can use a skill from the Knock plugin, which is listed in the Claude plugin marketplace on claude.com and supplies skills and MCP tools for building notifications. Beyond making that connection, the same skill finds and builds notification workflows and advises on triggering them from the developer's application. Its name is knock-setup.